The failure message "Max reconnection attempts exceeded" marks the point where the Zoom plugin's example Meeting SDK bot stops trying to get back into a meeting. Every handled disconnection adds one to `reconnectionAttempt`, and the limit is the configuration value `config.reconnect_max_attempts`. When the count reaches the limit, these two calls run:

```cpp
cleanup();
notifyFailure("Max reconnection attempts exceeded");
```

In the Meeting SDK Bot (Linux) guide in anthropics/knowledge-work-plugins, this check lives in `handleDisconnection`.